**Changing the rules halfway through a cached chat**

A hotel booking assistant moves from browsing to checkout. At that point the developer rewrites the system prompt and edits the tool list to add a payment tool. The app uses prompt caching, which reuses a cached prompt prefix, and these edits alter that prefix.

Claude Platform has two features that leave the start of the prompt alone. A mid-conversation system message adds a system instruction partway through a conversation, without changing the top-level system prompt or the cached prefix before it. The checkout rules can arrive this way.

Mid-conversation tool changes do the same for tools. They offer or withdraw tools partway through a conversation without changing the tools array, so the cached prefix stays valid. The assistant can offer the payment tool at checkout and withdraw it afterward.